**Getting a review when the cloud option is blocked**

Several things can keep ultrareview, Claude Code's research preview cloud review, out of reach: an organization with Zero Data Retention enabled, a provider such as Amazon Bedrock, or authentication with an API key instead of a claude.ai account. The changes can still be reviewed on the local side. Leave the `ultra` argument off `/code-review ultra` and run the plain command, `/code-review`, which performs a local review of your changes.